`/v1/messages` with the `browser` toolset is the endpoint to which the browser use tool's data handling status applies. The browser use tool lets Claude read and interact with webpages in a browser your application runs. On that endpoint, the tool is eligible for zero data retention, with restrictions applying to Covered Models, and it is not eligible for HIPAA.